A consultant finishes a sandboxed session on a Windows laptop, inspects his project folder's permissions, and finds that some entries are still there. Last week a session also crashed midway, and he wonders what it left behind.

Anthropic Sandbox Runtime (srt), whose Windows support is alpha, adds access control entries (ACEs) at `initialize()` and removes them at `reset()`, with one exception. The write grants on `allowWrite` roots, and the denies beneath them, are kept for the next session. Those are the entries he is seeing.

What does get removed is refcounted (reference-counted) across the user's concurrent hosts through the per-user session DB. As for the crash, a crash-recovery pass on the next `initialize()` cleans up after an unclean exit. The command `srt-win user status` lists the directories that still carry a kept grant.